Olu looks after a bank's developer tooling. His organization set up Claude Desktop 3P for programming alone, with conversations and longer tasks switched off. He hears that a combined chat and task experience is now the default and starts planning an urgent change to keep it away from his engineers.

The plan isn't needed. That experience is Unified Claude, on by default in current versions of Claude Desktop, and the Enterprise Admin Console has a **Unified Claude** switch for it. While an organization hasn't saved that switch, its earlier settings decide what members get. Where only Code was on, with chats and tasks turned off, members keep only Code. The console holds Unified Claude off for them with no end date, and Olu has nothing to do.

This differs for organizations that had Chat or tasks on, whose members get Unified Claude with tasks.